**I already built a little dashboard on my own last month. Am I right that the Spacefast plugin for Claude only publishes things Claude makes during the chat, so I'd have to start over?**

No, you would not need to start over. The Spacefast plugin for Claude supports two starting points. You can build the thing inside your conversation with Claude, or you can bring something that you already made. Either way, the next step is the same: you publish it with Spacefast. Your existing dashboard falls under the second route, so you can bring it as it is and publish it.